An event-ticketing company tests its Claude booking agent often, and the developer tracks in a spreadsheet which part of the app each experiment touched. The latest one rewrote the description of the seat-lookup tool, and he would like that recorded next to the results themselves.

Each variant directory read by the claude-api skill's eval report may contain an optional `summary.json`. Its `target` field names the kind of thing the variant changed and takes one of four values: `"system_prompt"`, `"skill"`, `"tools"` or `"code"`. For the seat-lookup rewrite, the entry is:

```json
"target": "tools"
```

A later variant that reworded the agent's instructions would use `"system_prompt"`. The file's other keys are `description`, `label` and `suspicious`. If a variant has no `summary.json`, the report builder falls back to the first line of that variant's `change.md`.